**Why a financial analysis in Claude can stall on missing data**

Companies do not all report the same metrics, and the historical record that Claude can reach through its integrations may have gaps. An analysis designed around numbers that turn out to be unavailable can be derailed partway through. To avoid losing that time, ask Claude what it can retrieve before the work begins, then shape your method around the answer. This habit is called confirming data availability upfront.